**Questions and answers on Intuit Mailchimp in the Claude marketplace**

*What kind of product is it?*
It is a plugin in the Claude marketplace, and it is used to create marketing campaigns.

*What does a user give it, and what comes back?*
The user provides business goals. The marketplace listing says the plugin responds with an omnichannel strategy (a plan covering multiple marketing channels) that is backed by data.

*Does it produce only copy?*
According to the listing, it does more. The output includes ready-to-use layouts, "not just the text".

*What does the listing claim about time and branding?*
It says users move from goals to campaigns in seconds, save hours of manual work, and get brand consistency.

*Which tools does it list?*
There are 12. Their names are campaign-planner, edit-campaign, set-active-campaign, get-campaign-content, edit-text, get-enrichment, get-email-themes, apply-theme, replace-image, generate-image, scrape-product-images and save-to-mailchimp.

*What is needed to send a finished campaign?*
Sending involves a Mailchimp account. The listing offers the choice to "connect or create a Mailchimp account", after which the user imports the assets and reaches their audience.